**Matching resolved connector requests to connectors**

Joining Activity Feed records of connector request decisions to the results of `GET /v1/organizations/connectors` (the beta Connectors API for Claude Enterprise) by connector `id` compares two different identifiers. The feed's `admin_connector_request_resolved` activity refers to the directory connector the request concerned. Decisions taken in claude.ai add a complication, because the recorded value may be an older identifier. The field holding that reference is `mcp_server_id`.